**`allow` for `"*"` on Claude Desktop's local GitHub connector**

An `allow` for `"*"` in the `toolPolicy` of the built-in GitHub connector doesn't cover seven irreversible tools in Claude Desktop on third-party inference:

- `merge_pull_request`
- `push_files`
- `create_or_update_file`
- `delete_file`
- `actions_run_trigger`
- `pull_request_review_write`
- `delete_repository`

The user can still approve one of these tools for the rest of a task, unless the admin sets that tool to `ask`.